Before an all-hands demo, a furniture maker's IT admin wants to sort plugins by how far they reach, putting those that declare outside servers or command-line tools on top. The Claude Enterprise Plugins API gives each plugin object a `reach` field with four possible readings: `contained`, `privileged`, `remote`, or `null`. A plugin that declares an MCP server or a CLI, for example, reads `remote`, and `null` means unclassified. Listing with `GET /v1/organizations/plugins` and the `read:plugins` scope returns the value for every plugin. A stricter filter selects anything other than `contained`, which also catches values added later. Two limits apply. The field describes the served version, the one members are given, so a newer unserved version must be checked separately. For an older version, the stored value can understate its reach.